**Q: Is there a named pattern for a Claude agent that streams each turn while my own code handles the tool calls? TypeScript SDK.**

Yes, it is the Streaming Manual Loop. An agentic loop is code that calls Claude repeatedly and runs the tools Claude asks for between calls. The Streaming Manual Loop builds that from three parts of a TypeScript program:

1. `stream()`, called as `client.messages.stream(...)`, which delivers the turn's content incrementally.
2. `finalMessage()`, which gives you the complete `Anthropic.Message` for that turn even though it was streamed.
3. A tool-use loop around those two calls, which works from the finished message.

Await `finalMessage()` directly inside the loop. It handles completion, error and abort states internally, so the stream's `.on()` events need no `new Promise()` wrapper.